**We're watching output tokens closely. Which way of getting updates out of Claude Fable 5.2 is cheaper?**

The harness reminder is. In Anthropic's testing on multi-turn coding tasks, appending this message after several silent tool-calling steps roughly halved the longest silent stretch, with no noticeable increase in tokens or time:

```text
The user hasn't heard from you in a while: say in a few words what you're doing, then continue.
```

It is sent as a turn-scoped system message (beta, `mid-conversation-system-clear-at-2026-08-21` header), so your platform must support mid-conversation system messages.

The other technique, system prompt text asking for an opening line, brief updates and a closing recap, raised output tokens per task by roughly 20 percent. In return, Claude Fable 5.2 wrote a message before its first tool call in every run of the coding tasks.